Before relying on dynamic routing across all available AWS regions on `bedrock-mantle`, confirm that your model qualifies. In Claude in Amazon Bedrock, the qualifying models are Claude Fable 5.1, Claude Fable 5, Claude Opus 5.5, Claude Opus 5, Claude Opus 4.8, Claude Opus 4.7, Claude Sonnet 5.5, Claude Sonnet 5, Claude Haiku 5.5, and Claude Haiku 4.5. These ten are the models for which the global endpoint is available.